# Troubleshooting: Compliance API activities that look wrong but are expected

These entries concern records returned by `GET /v1/compliance/activities`.

**Projects finished publishing after a stop request.**
A `design_systems_migration_stop_requested` activity means that a member asked to stop a migration of Claude Design projects to claude.ai artifacts before it ended. The stop applies to projects not yet started: the migration begins publishing no more of them. Projects it is already publishing are not interrupted.

**A member asked to stop twice, yet one activity exists, or none.**
The feed records only a stop request that was accepted, and never more than one for a given migration. To find the run in question, match `design_systems_migration_id` (a value such as "dsmg_01HX...") with the `design_systems_migration_started` activity that named it.

**`webhook_url` is shorter than the configured address, or blank.**
On `inference_hooks_config_updated`, this field describes the endpoint to which Inference hooks sends prompts, responses and files or their details. It holds the scheme and host alone, as in `https://hooks.example.com`. Port, path and query are never included. An empty value has two possible causes: the address cannot be shown safely, or the activity was recorded before the field was limited to scheme and host.

**`allow_files_over_limit` is null or missing.**
This optional field on the same activity says whether a file over the size limit is accepted with no file validation. It is null or absent in two situations:

- A save of the settings left it out, and the setting is not available to the organization.
- The record was written when the organization's Inference hooks setting was turned on, and file validation was not on. That record also sets `enabled` to false.